After several hours, the research agent that Dmitri built for a museum has accumulated a huge history of old messages, tool calls and tool results. He worries that it will run out of room before it finishes cataloguing the collection.

The Claude Platform addresses this in three ways. The context window, the material Claude has in view at once, goes up to 1 million tokens, which Anthropic offers for more comprehensive and data-intensive use cases. Compaction automatically summarizes older context when the conversation approaches token limits, so earlier work is carried forward in shorter form. Context editing automatically clears tool calls and results. The two management features act differently: compaction condenses older context, while context editing removes tool traffic. Dmitri's agent has both a long history and many tool results, so both features apply to it.